Named profiles let the Claude Platform `ant` CLI work with more than one workspace. A profile is the name under which the CLI stores a sign-in, and a token from an interactive sign-in is scoped to one workspace at most, so each workspace gets its own profile. While signing in, choose the workspace in the browser, or pass `--workspace-id` to skip the picker. The sign-in makes the named profile active, so return to your usual one afterward.

```bash
ant auth login --profile other-ws
ant profile activate default
```